A release bot at a mobile game studio runs on the Claude API. It starts a test suite in the background and is told in its prompt to deploy only after the tests pass. The developer wants to know whether that instruction is enough protection.

It isn't. The test suite is an async tool call, meaning that its result comes later in the conversation, and Claude keeps working while it runs. Claude can therefore call the deploy tool before the check has passed. Claude's reading of a tool result should not be what holds the step back.

The application's own code is the main safeguard for risky steps such as a deploy, refund, or payment. The studio should enforce the check in the function behind the deploy tool, which refuses the call until the studio's own records show that the tests passed.